**The Agent Battle event server and who restarts it**

The event server is the server that each participant's Minecraft bot connects to, outbound, in the Agent Battle workshop (anthropics/cwc-workshops). It counts as unreachable when a request to `$EVENT_URL/api/config` fails. The `cwc-fix` command assigns that failure to the facilitator, who restarts the server from their hosting dashboard. Nothing needs fixing on the participant's machine. Claude is to tell the participant to flag the facilitator, and the bot reconnects automatically once the server is back.